Once traffic has landed on a tunneled server, something still has to decide whether it may run that server's tools. For Model Context Protocol (MCP) servers that Claude Enterprise reaches through an MCP tunnel, a per-server sign-in makes that decision: OAuth, required on each server in line with the MCP authorization specification. Depending on the deployment, there can be a second task, setting up OAuth sign-in through the tunnel, so confirm whether it applies to you.